An operations engineer added a new setting, saw it work on the first launch, and found it gone after a routine refresh of the runtime. The CLAUDE.md of riv2025-long-horizon-coding-agent-demo, an archived coding agent on AWS Bedrock AgentCore, warns about exactly this. The Makefile target `update-runtime-env` replaces all environment variables, so any variable missing from that target is wiped on the next update.

The trap appears when a variable is added to the `launch` target but forgotten in `update-runtime-env`. According to the project's notes, this was the root cause of its issues #5 to #13, in which `CLAUDE_CODE_USE_BEDROCK` went missing.

Avoiding it means adding each new variable to both targets in the Makefile before running:

```bash
make update-runtime-env
```